A request to `status.example.com` that matches nothing in Claude Tag is refused if a domain entry names that host while allowing just certain paths or methods, and allow entries limit methods by default. Outside that case, a request matched by neither an entry nor a credential is decided by the network access setting of the channel's environment, Claude's working sandbox. Both behaviors belong to Agent Proxy, Claude Tag's network layer. Domain entries are host rules that Claude Enterprise organizations alone can manage through the beta Claude Tag API.